After a nightly job failed, Fatima, a junior developer at a travel startup, ran it again with GitHub's debugging switched on. The log came back far longer than usual and full of JSON, though she had changed nothing in the workflow file.

The cause is the `show_full_output` input of the Claude Code Base Action, the GitHub Action that runs Claude Code in workflows. This input shows the full JSON output. Its default is `'false'`, but it is automatically enabled when GitHub Actions debug mode is active, which is what happened on her second run.

The input carries a warning: full output may expose secrets. That risk applies whether someone sets `show_full_output` deliberately or debug mode enables it. The action's README points to its security documentation for important considerations about this input.